Two placement mistakes can undo an attempt to refuse unsandboxed SSH sessions in Claude Desktop. On devices configured by the Enterprise Admin Console or a bootstrap server, a value in a device management profile is dropped, so the setting has to go in the console or the bootstrap server. On other devices, a profile with this setting takes the place of the local configuration, so that profile has to carry the entire configuration. The setting in both cases is `sshHostSandboxUnavailable`.